**How do I stop an unattended Claude Managed Agents session from spending more than $20?**

Give it a budget, a hard cap on the session's spend, in the `client.beta.sessions.create()` request. The field has the shape `budget: {type: "limit", max_list_cost: {amount, currency}}`. The `amount` is in cents, so `"2000"` means $20 and `"500"` means $5, while `"20"` would cap the session at twenty cents.

Timing matters: the budget has to be present at creation. A later session update can change it or remove it, but a session created without one can never have one added. When the cap is reached, the session pauses in the `idle` status, and the attached `stop_reason` has more information about why the agent stopped.